**Catching expensive errors early in a financial analysis**

An unreasonable assumption or an omitted component can be costly to correct after a financial analysis is finished. With Claude, such issues can often be found beforehand. The user asks for the planned methodology, looks at which data sources Claude means to draw on, tests the key assumptions for reasonableness, notes anything missing and changes the approach before investing time in detailed calculations. That step is the pre-execution review of Claude's analysis plan.